`claude mcp login <name>` and `claude mcp logout <name>` are CLI commands added in Claude Code 2.1.186. They handle authentication for MCP servers from the command line, without opening the interactive `/mcp` menu. For completing authentication over SSH, they come with `--no-browser` stdin redirect support.

```bash
claude mcp login <name>
claude mcp logout <name>
```